Two services at a property-rental startup reach Claude through Anthropic's AWS clients, one in C# and one in Java. Their mock server asserts on the credential header, and the team needs to know which assertions an upgrade to Claude API version `2026-10-21` breaks.

The C# one changes. In the `Anthropic.Aws` release that depends on v13 of `Anthropic`, `ApiKey` in `AwsClientOptions` and `ANTHROPIC_AWS_API_KEY` go out as `Authorization: Bearer <key>` in place of `X-Api-Key`. The Java one stays as it is, since `apiKey` on the `AwsBackend` builder was already a bearer token.

AWS clients in the other languages switch just as C# does, for both their key option and `ANTHROPIC_AWS_API_KEY`: Python `AnthropicAWS`, TypeScript `@anthropic-ai/aws-sdk`, Go `aws.ClientConfig`, PHP `Anthropic\Aws\Client`, and Ruby `Anthropic::AWSClient`. Any stub, middleware or gateway in front of them that reads `X-Api-Key` should read `Authorization`.